A business journalist is writing about how executives in several countries discussed demand this quarter compared with earlier years. He needs to see who said what on each call, along with the slides and official documents around it. Quartr, listed as a plugin in the Claude marketplace, addresses this kind of need. According to its listing, Quartr gives access to earnings calls, both live and historical, so current and past calls are both covered. Its transcripts come with speaker identification, which ties a remark to the person who made it. The listing also names slide presentations, filings, reports and event summaries. For geographic reach, Quartr states that the material comes from public companies across 65+ markets.